The Model Context Protocol (MCP) benefits AI applications and agents by giving them access to an ecosystem of data sources, tools and apps. Data sources include things like local files and databases, and tools include things like search engines and calculators. This access enhances what the application or agent can do and improves the experience of its end-users.